**Decision guide: where should a Claude Code verification check run?**

A verification check written as a Claude Code skill (a markdown procedure in `.claude/skills/`) can start in four ways: standalone, embedded, chained, or on every pull request (PR). These questions follow the advice in Delba de Oliveira's July 22, 2026 article on verification loops.

**Does the check apply across several workflows?** Keep it standalone, which means you invoke it deliberately. De Oliveira advises skipping the embedded pattern for checks that span workflows, because a standalone skill can be invoked from any context.

**Does it belong to one workflow whose skill you can edit?** Embed it, so that it fires as part of the producing skill. Editable means a skill you authored, or a project-level installation where you control SKILL.md.

**Is the producing skill built in or managed by a plugin?** Embedding is ruled out for built-in skills and for plugin-managed skills that are overwritten on update. Chain the verification instead.

**Should the steps always run together?** Chain them. One skill calls the next at its end, several verified handoffs run end-to-end, and the developer steps in only when something escalates back. If the steps are independent enough that you sometimes want one without the others, you can skip chaining, since it gives up flexibility in exchange for automation. Test a chain before deploying it broadly, because chained loops can increase token spend.

**Is the chain solid on your own changes?** It can then run on every PR, where a teammate's change meets the same skills, rubrics and standards whether or not the author remembered to invoke anything. Wait if the chain is still in flux, since each adjustment to a PR-wide gate becomes a team-visible event.